`subprocess.check_output` links git to Claude token counting in Python. Called with `["git", "show", "HEAD:CLAUDE.md"]` and `text=True`, it returns the file as last committed. The working copy comes from `open("CLAUDE.md").read()`. Each string passes through a `count` helper built on the Anthropic Python SDK, and the two results are subtracted.

```python
from anthropic import Anthropic
import subprocess

client = Anthropic()
def count(text: str) -> int:
    return client.messages.count_tokens(
        model="claude-opus-5-6",
        messages=[{"role": "user", "content": text}],
    ).input_tokens

before = subprocess.check_output(["git", "show", "HEAD:CLAUDE.md"], text=True)
after = open("CLAUDE.md").read()
print(count(after) - count(before))
```